**I figured the Wrike plugin for Claude stops at basic tasks and comments, so Wrike blueprints and request forms aren't covered. Am I wrong?**

You are, since the plugin lists tools for both. The Wrike plugin in the Claude marketplace has two blueprint tools: `search_blueprints`, which searches blueprints, and `create_item_from_blueprint`, which creates an item from one. Request forms get four tools. `search_requestforms` searches for forms and `get_requestform` retrieves one, while `prefill_requestform` and `submit_requestform` prefill and submit a form. Only the search tool uses the plural "requestforms" in its name, and the other three use the singular "requestform". Together, blueprints and request forms account for six of the plugin's 24 listed tools.